**Worked Example: Provisioning John Doe and His First Zoom Meeting**

The Zoom plugin in Anthropic's knowledge-work-plugins repository shows skill chaining, in which the zoom-rest-api skill is used first for users and then for meetings, through a function called `provisionUserWithMeeting`. Its sample call is:

```javascript
const result = await provisionUserWithMeeting(
  {
    email: 'newuser@example.com',
    firstName: 'John',
    lastName: 'Doe'
  },
  {
    topic: 'Onboarding Meeting',
    startTime: '2024-02-01T10:00:00Z',
    duration: 30
  }
);
```

First, the helper `getAccessToken` fetches a Server-to-Server OAuth token. It POSTs a null body to `https://zoom.us/oauth/token?grant_type=account_credentials&account_id=<ZOOM_ACCOUNT_ID>`, authenticates with an `Authorization: Basic` header holding `ZOOM_CLIENT_ID:ZOOM_CLIENT_SECRET` in base64, and returns the response's `access_token`.

Next, John is created as a Licensed user (type 2) with the `autoCreate` action, which activates the account immediately. Polling for activation would happen only if his status were something other than `active`.

Then the meeting is created. This call supplies a topic, a start time and a duration of 30 but no timezone, so the function falls back to 'America/Los_Angeles'. Had the other values been missing too, the topic would have been "John's Meeting" (the first name plus "'s Meeting"), the start time one hour from the moment of the call as an ISO string, and the duration 60.

A successful run returns `success: true` together with a `user` object and a `meeting` object. A failure caught during user creation, activation or meeting creation returns `success: false` and the error message. A commented-out line in the catch block notes that the user can optionally be deleted when the user was created but the meeting was not.